**Q: We run two apps on the same Claude model in Microsoft Foundry, and I'd like to manage their rate limits separately. I figured it was one deployment per model, so am I stuck sharing?**

You aren't limited to one. Foundry lets you create multiple deployments of the same Claude model, each under a different name, to manage separate configurations or rate limits. A deployment is a model instance inside your Foundry resource that you call through the API.

Deploy the model twice and give each deployment its own name. Each app then sends its deployment's name in the `model` parameter of its requests. The name defaults to the model ID, so customize it during setup, and choose carefully because it cannot be changed after creation.